`_background_memory_update` is the worker that the Claude Cookbook's Python `InstantCompactingChatSession` runs in a background thread to create or refresh the conversation summary. It takes its `threading.Lock` briefly to read shared state and again to write results, while the Claude API call happens unlocked. With no new messages it returns early, and exceptions are caught and printed.

```python
try:
    with self._lock:
        current_session_memory = self.session_memory
        last_index = self.last_summarized_index
    if current_session_memory is None:
        new_memory = self._create_session_memory(messages_snapshot)
    else:
        new_messages = messages_snapshot[last_index:]
        if not new_messages:
            return
        new_memory = self._update_session_memory(new_messages)
    with self._lock:
        self.session_memory = new_memory
        self.last_summarized_index = snapshot_index
        self.tokens_at_last_update = current_tokens
        self.last_update_time = time.time()
except Exception as e:
    print(f" [Background] Error updating memory: {e}")
```